The Godot Game Design plugin in the Claude marketplace includes two components. The first is Pagespool Game Builder for Godot, which connects to api.pagespool.com. The second is named godot-game-design and is meant for requests about games, mechanics and scripts made with Godot or GDScript. Both appear under "What's included" on the plugin's listing.